The founder of a two-person bookkeeping startup knows she wants to nurture leads but has no idea whether that takes three messages or ten. She doesn't need to decide. In the email-sequence skill of Anthropic's Marketing plugin (knowledge-work-plugins repository), the number of emails is an optional input, and when it is missing the skill has Claude recommend a count from its sequence type templates. The lead nurture template suggests 4-6 emails over 3-4 weeks. Timing or cadence preferences are also optional; she could say "every 3 days", "weekly" or "aggressive first week then taper off". So is additional context: offers, discounts or incentives, CTAs (calls to action) or landing pages to link to, content assets such as blog posts, case studies, videos and guides, product features to highlight, and competitor differentiators.